"Read before editing" is the rule for improving a past dynamic workflow run in Claude Managed Agents (beta). Whether the goal is quality, cost or speed, the workflow that the agent wrote for that run is read ahead of any change. The rule covers edits to the client's own code as well as edits to the agent. Reading takes a paid turn, so approval comes first. One exception: when the user dictates the exact edit, make it, mention that the workflow is unread, and offer to read it.